**Q: Our wrapper script wipes the environment before it starts Claude Code for Claude Desktop. Did the 2.1.331 update need any change to it?**

Yes, it needed one exported variable. Claude Desktop v7.37095.0 (2026-11-24) added `CLAUDE_CODE_DISABLE_SHIP` for third-party (3P) deployments. The app sets this variable to keep two commands that were new in Claude Code 2.1.331, `/ship` and `/steward`, turned off.

A custom launcher that starts Claude Code and clears or filters the environment can strip out the value that the app set, so the launcher must export the variable itself. Order matters, and the export belongs after the clearing or filtering step:

```bash
# after the environment is cleared or filtered
export CLAUDE_CODE_DISABLE_SHIP=1
```